**Q: Which CA are our added Docker Compose hosts on now that a second install with the new certificate option is running? And how do I get them across? (Claude Enterprise MCP tunnel.)**

They still use the first install's certificate authority (CA), because setting up the second install doesn't change them. You move them yourself, and only after the second install passes the setup page's tool call test. For each host, use that host's own name and directory to remove it, then add it again from the second install, which is now the first host. Do this before you remove the first install, since an Owner revokes the first install's CA during that removal if nothing else uses it.